Priya writes technical documentation and keeps downloading Markdown files from her team's repository in a browser so that Claude can work with them. Her company deploys Claude Desktop with its own model provider and has set up the GitHub connector, so a Cowork project can take those files directly. A Cowork project groups local folders, instructions, and memory for recurring work.

On the project's page, she adds files, chooses **GitHub**, and picks a repository, a branch, and the files. Claude Desktop copies the text files among her selection to her computer.

Both conditions are required: the organization's own model provider and the GitHub connector. One exception applies. If the organization has turned on the project coordinator, projects offer neither **GitHub** nor **Sync now**, the button that fetches newer versions of the copies.